Testers of Hana's Claude Code plugin think it has frozen, because her Asana search command shows nothing until the very end.

The tool-usage guide in the mcp-integration skill of Anthropic's plugin-dev toolkit treats this under user experience. A command should tell the user what is happening before it calls an MCP (Model Context Protocol) tool, and show progress afterwards:

```markdown
Steps:
1. Inform user: "Searching Asana tasks..."
2. Call mcp__plugin_asana_asana__asana_search_tasks
3. Show progress: "Found 15 tasks, analyzing..."
4. Present results
```

For long operations the guide advises more: warn the user up front, break the work into smaller steps with incremental updates, and finish with a summary.

```markdown
Steps:
1. Warn user: "This may take a minute..."
2. Break into smaller steps with updates
3. Show incremental progress
4. Final summary when complete
```

Hana's testers would then see messages before, during and after the work.